**Q: Vision pipeline owner here. It's on Claude Sonnet 4.6 today. Anything image-specific to fix before Claude Sonnet 5.6?**

Two things, and both come from higher per-image limits. On Claude Sonnet 5.6, the long-edge limit is 2,576 pixels instead of 1,568, and the visual token limit is 4,784 instead of 1,568. The same jump applies when you start from Claude Sonnet 4.5, Sonnet 4 or Haiku 4.5.

The first effect is cost. A 2,000×1,500 image uses about 2.5 times as many tokens, so redo your estimates for large images.

The second effect is on coordinates. If your code rescales the points or bounding boxes that Claude returns, base the calculation on the higher limits. Rescaling with the lower ones can give wrong coordinates, and no error is raised to warn you.